Proof of project ownership is one of the requirements of the data controls API, the beta Claude API interface that sets buckets and keys for Enterprise Frontier Safeguards (EFS) on Google Cloud's Agent Platform. It applies project by project: each Google Cloud project that sends requests needs it, and so does each project that holds a Cloud KMS key or a Cloud Storage bucket. The setup guide from the Anthropic account team explains how to meet this requirement.